Dmitri runs Claude Code with a mod from a colleague already installed, and he is about to add his own, which also reacts to tool calls. He wonders whether the two will overwrite each other, and what happens after his function finishes.

Claude Code arranges the handlers for one event as a middleware chain, in which each handler passes control to the following one. A hook (an event handler in a mod) moves things along by calling `next(e)`, where `e` is the event. That call runs the next handler, which is either another mod's hook or, once the chain ends, Claude Code's own behavior. It resolves to the result:

```javascript
on('tool.call', async ($, e, next) => {
  const result = await next(e)
  return result
})
```

Both hooks can therefore take part in the same tool call, provided the earlier one calls `next`; a hook that skips it stops the chain.